Shallow reasoning from Claude Opus 4.7 on a hard problem has two remedies. The fallback, for applications that can't afford more latency, is a pointed instruction such as "This task involves multistep reasoning. Think carefully before responding." The preferred fix is to let the model spend more tokens instead of compensating through the prompt, which means sending a higher effort level in the Messages API field `output_config.effort`.